# Worked example: coding work missing from a Claude monthly recap

Dana is on a Max plan with memory on. She opens Reflect, the page that shows Claude's monthly recap, and finds that coding takes a small share of the topic breakdown, although she used Claude Code and Cowork heavily. She goes through the possible causes in order.

**When was the recap saved?** One saved before November 24 contains no sessions until it is regenerated. Dana clicks the refresh icon beside the date-range dropdown to regenerate it for the current range.

**Where did the work run?** The recap reads Claude Code sessions and Cowork tasks that run in the cloud. Those that ran only on her laptop are left out by design. So is a cloud session where Anthropic can tell that Claude used a tool on her computer, phone or browser, and so is any session that used a health integration or linked accounts in Personal Finance. The time she had Claude open during that work is still recorded.

**How many sessions were there, and how long?** With many cloud sessions, only the newest are read, so her older ones can be absent. A long session is read only at its start, and in a few cases it is skipped altogether. A session may also be missing because it couldn't be read at the moment the recap was made.

**Is the number simply wrong?** Claude generates the summary and the topic breakdown from chats and from cloud sessions and tasks, so the proportions or the narrative can occasionally be inaccurate. Since one percentage still looks off, Dana reports it with the thumbs feedback on the page.